**403 on Microsoft Foundry in Claude for M365**

A 403 error on Foundry direct, where the Claude for M365 Office add-ins call a Microsoft Foundry resource directly, means a valid token lacks the right permissions. Check the resource's networking rules, or confirm that the API key belongs to the right resource. For keyless sign-in, which authenticates with each user's Microsoft Entra ID token, confirm that the user holds the Cognitive Services User role on the resource.